**We want to build our own agent with our own control flow and tight limits on what it may do, but we'd rather not reinvent what Claude Code already has. What should we use?**

Use the Agent SDK, which is the option for fully custom workflows. It lets you build your own agents that are powered by Claude Code's tools and capabilities.

You keep full control over three things: orchestration, tool access, and permissions. That covers both the control flow and the limits you describe. If all you needed was to run several full Claude Code sessions in parallel and watch them from one screen, background agents would cover that, but a custom agent of your own design calls for the Agent SDK.